Adalat AI builds justice technology for courts across India and the Global South, and it launched a WhatsApp case information helpline in India on the Claude API. Anthropic's case study of the nonprofit says the team was already in conversations about expansion to three more countries: Ghana, Kenya, and Zambia. The case study presents these as discussions under way.